**Practice set: would this Agent Skill upload meet the rules?**

A custom Agent Skill for the Claude API needs a `SKILL.md` file whose YAML frontmatter has a `name` and a `description`. Judge each case, then read the answer.

**1.** `name: Invoice_Parser`
Not valid. A `name` may use only lowercase letters, numbers and hyphens. `invoice-parser` fits.

**2.** `name: claude-invoice-parser`
Not valid. `claude` is a reserved word, and so is `anthropic`.

**3.** A lowercase, hyphenated `name` that is 64 characters long, with no reserved words.
Valid. The ceiling is 64 characters.

**4.** `description: "<task>Parse invoices</task>"`
Not valid. XML tags are barred from `description`, and from `name` too.

**5.** `description: ""`, on the theory that the body of `SKILL.md` explains everything.
Not valid, since the field must be non-empty. The theory is also mistaken. When a request to a supported model such as `claude-opus-5-6` lists a Skill, the model first sees only the name and description in its system prompt, and it loads the full instructions when it needs them.

**6.** A `description` of 1,200 characters.
Not valid. It must be cut to 1,024 characters or fewer.

**7.** A 12 MB zip archive that expands to 41 MB.
Not valid. The 30 MB cap applies to all files combined, measured uncompressed.

**8.** Every upload passes, and one Messages API request lists 22 Skills in `container`.
Too many. A request can specify 20 Skills at most. Unused Skills also affect performance, so drop those first.